**`events.stream`, `user_message`, `try_next`: the order of calls (Managed Agents, Rust SDK)**

`events.stream(&session.id)` comes first when a Rust client starts a turn in Claude Managed Agents (beta), because it delivers only events later than its opening. The user message goes out second, and the read loop follows. Swapping the first two steps can lose events. In this code, `send` is your helper around `events.send`.

```rust
use anthropic::types::beta::sessions::events::BetaManagedAgentsEventParams as UserEvent;

let events = client.beta().sessions().events();
let mut stream = events.stream(&session.id).await?;
send(UserEvent::user_message("Write a script that prints the first 20 primes")).await?;
while let Some(event) = stream.try_next().await? {
    // match on event
}
```